# Design brief: a product-catalog service on Claude Platform on AWS

**Goal.** A retailer wants a chat assistant for shoppers and a nightly job that rewrites thousands of product descriptions. Both will call Claude Platform on AWS. This brief matches each need to a supported feature.

**Chat replies that appear as they are written.** Use streaming. The platform has full SSE (server-sent events) support for real-time responses.

**The nightly rewrite.** Submit batch requests, which suit high-throughput workloads.

**A style guide used by many requests.** Upload it with the Files API and reference it across requests.

**Repeated context.** Prompt caching covers tools, system prompts and message history, and it reduces latency and cost. The team can choose among the 5-minute TTL, the 1-hour TTL and automatic caching.

**Stock lookups.** All tool use capabilities are available, so the assistant can be given an inventory tool.

**Price calculations.** The code execution tool runs code in a sandbox that Anthropic manages.

**Harder questions.** Adaptive thinking and the effort parameter are set with the Claude API's own parameters. Extended thinking is also available with those same parameters, limited to the models that support it.

**Model values.** The team plans to trial Claude Haiku 5.5 (`claude-haiku-5-5`), Claude Sonnet 5.6 (`claude-sonnet-5-6`) and Claude Fable 5.2 (`claude-fable-5-2`). These strings go into `model` as written. They match the first-party Claude API's IDs, and the configuration must not wrap them in a Bedrock-style ARN or add an `anthropic.` prefix.